**Bug report: an event relay mishandles Claude web search streams**

*Component:* a Python relay that reads server-sent events from the Claude Messages API (`"stream": true`) and forwards them to a browser as parsed dictionaries. Three defects appeared once the web search tool was enabled.

*Defect 1: `KeyError` on `index`.* The relay read `event["index"]` for every event. A `ping` event is only `{"type": "ping"}`, and one can land between two text deltas. Text blocks, whether they come before or after the search, open as `{"type":"text","text":""}` in `content_block_start` and grow through `text_delta` deltas tagged with the block's `index`.

*Defect 2: JSON errors on the query.* The relay parsed each `partial_json` value separately. The `server_tool_use` block, which represents the search call, starts with `"input":{}`, and its `input_json_delta` fragments are pieces of one string. Anthropic's example sends `""` first and `{"query` second. Only the joined string, `{"query": "weather NYC today"}`, parses.

*Defect 3: results never forwarded.* The relay waited for deltas on the block after the call. That `web_search_tool_result` block sends none: its `content` array is in `content_block_start`, and `content_block_stop` follows. Its `tool_use_id` repeats the call's `id` (`srvtoolu_014hJH82Qum7Td6UV8gDXThB` in the example), which lets the relay pair the two consecutive blocks.

*Fix:*

```python
import json

fragments, queries, results = {}, {}, {}

def handle(event):
    kind = event["type"]
    if kind == "content_block_start":
        block = event["content_block"]
        if block["type"] == "server_tool_use":
            fragments[event["index"]] = (block["id"], [])
        elif block["type"] == "web_search_tool_result":
            results[block["tool_use_id"]] = block["content"]
    elif kind == "content_block_delta":
        delta = event["delta"]
        if delta["type"] == "input_json_delta" and event["index"] in fragments:
            fragments[event["index"]][1].append(delta["partial_json"])
    elif kind == "content_block_stop" and event["index"] in fragments:
        call_id, parts = fragments.pop(event["index"])
        queries[call_id] = json.loads("".join(parts))
```

A `ping` matches no branch and passes through harmlessly.